**Troubleshooting: finding the delete and rename controls in the Claude app**

**I have a conversation open and cannot see a way to delete or rename it.**
The options are behind the conversation's name. Look at the top of the screen, where the name of the open conversation is shown, and click it. Both "Delete" and "Rename" then appear for that conversation, and you select the one you need.

**I want to delete many conversations but cannot find where to do it.**
Deleting in bulk, meaning several conversations at once, happens in Recents, the list of conversations. Hover over the left side of your window and select "View all" to get there.

**I am in Recents and see no boxes to check.**
A conversation's selection box is revealed on hover. Move the pointer over a conversation you want to delete and its box will appear. Check the box to select that conversation for bulk deletion, and do the same for each further conversation you want to remove.

**I checked the boxes but the conversations are still listed.**
Checking a box only selects a conversation. The deletion is a separate, final step: once your selection is complete, click the "Delete Selected" button.